**Why a Claude artifact keeps asking permission for a tool**

When a Claude artifact (an app-like page or tool that Claude built) asks for permission every time it uses a certain tool, your organization has set that tool to "Needs approval." The repeated prompts stop only if "Always allow" is offered and you choose it. Without that setting, the request comes at the artifact's first need for a connected app: Claude shows the apps and tools involved, you approve them or turn particular tools off, and later uses remember your selection. This applies on web and desktop with Pro, Max, Ultra, Team, or Enterprise.